The `mcp_server_name` field holds the `name` of one entry in `mcp_servers`. It belongs to the MCPToolset, the object in `tools` that configures a server's tools in Claude's MCP connector, the beta Messages API feature for remote Model Context Protocol (MCP) servers. In this fragment, `example-mcp` appears twice, which pairs the two objects:

```json
{
  "mcp_servers": [
    {
      "type": "url",
      "url": "https://mcp.example.com/sse",
      "name": "example-mcp",
      "authorization_token": "YOUR_TOKEN"
    }
  ],
  "tools": [
    {"type": "mcp_toolset", "mcp_server_name": "example-mcp"}
  ]
}
```